Changes to `ReviewExpiryDays`, or to `review_expiry_days` if you use Terraform, reach backward as well as forward. This value is the number of days after which Safety Case files and your team's responses expire in customer-owned Amazon S3 storage for Enterprise Frontier Safeguards (EFS, in beta). A new number covers the files that are already in the bucket too. Lowering it can therefore expire older files and remove earlier versions of files.